**The `BetaDeletedPlugin` object**

`BetaDeletedPlugin` is the object returned, with HTTP status 200, when a call to Delete Plugin (`DELETE /v1/organizations/plugins/{plugin_id}`) succeeds. That endpoint belongs to the Claude API's Plugins API, available to Claude Enterprise organizations only. An example response body:

```json
{
  "id": "plugin_01JyHfbRkZvD1gW7oTqXc3Ne",
  "plugin_id": "plugin_01JyHfbRkZvD1gW7oTqXc3Ne",
  "type": "plugin_deleted"
}
```

In this example `id` and `plugin_id` hold the same value, and `type` is `plugin_deleted`.